Following a rebrand, a pet-insurance company's claims tool has a new name, and next month it gains a second hostname. A developer maintains the entry that lets Claude call the tool from Slack and would rather not delete and rebuild it for each change.

An update handles both. The entry is a credential on a Claude Tag Bundle, and the Claude Tag API (beta, Claude Enterprise organizations only) can change its name, hosts, or paths. Send only the fields to change, because omitted fields keep their values. For the rebrand, that means the new `display_name`. The second hostname takes more: some updates, adding a host among them, must also send the secret, so the developer needs it on hand. Any list sent replaces the stored list, so `allowed_hosts` should name both the existing host and the new one.